**When I wire up a Zoom Video SDK web app, should I attach my event listeners after joining the session, once there's something to listen to?**

No, listeners are registered at the very start. The Video SDK Web preflight runbook in the Zoom plugin for Claude, from Anthropic's knowledge-work-plugins repository, gives this lifecycle order:

1. Initialize the SDK client/context and register event listeners.
2. Generate or fetch the session token from the backend.
3. Join the session and establish media streams.
4. Handle participant, media and control events during the active session.

Listener registration thus belongs to step 1, ahead of both the token and the join. The runbook's decision tree names a listener binding or order issue as one cause of stuck media state.